An in-house generator produces the tool schemas for a ferry operator's timetable assistant, and it sprinkles in extra keywords that only the team's own form builder understands. After the switch to Claude Opus 5.6, requests fail with a 400 error.

The tools are marked `strict: true`, which turns on strict tool use. With strict tool use or structured outputs (schema-shaped JSON responses), Claude Opus 5.6 returns a 400 error for most keywords that aren't part of JSON Schema. Strip them before sending, and replace `nullable` with an `anyOf` that lists the original schema and `{"type": "null"}`.

Timing matters too. Changing a tool's schema counts as an edit to earlier turns. When a thinking block is sent back, Claude Opus 5.6 checks that the system prompt, tools and messages before it are unchanged, and by default a failed check returns a 400 error. Make the cleanup in new conversations where possible.